**Q: My session got cut off partway through a protocol with the clinical-trial-protocol skill from anthropics/healthcare. I assume I have to start over from the beginning?**

A: You should not need to. Anthropic's skill is designed so that restarting it resumes an interrupted run from your last completed step. It keeps its data in a `waypoints/` directory, and when the file `waypoints/intervention_metadata.json` exists, the welcome message reports the protocol in progress using this template:

```
✓ Found existing protocol in progress: [Intervention Name]
  Type: [Device/Drug]
  Completed: [List of completed steps]
  Next: [Next step to execute]
```

That display gives you the intervention name, whether it is a device or a drug, which steps are finished and which step runs next, all shown above the mode selection menu.